# `make reset` Compared with Targeted Fixes in the Coding Agent Demo

Operators of Anthropic's `riv2025-long-horizon-coding-agent-demo`, an archived AWS re:Invent 2025 demo that is no longer maintained, have a broad remedy and a narrow remedy for two of its common problems.

**The broad remedy.** `make reset` wipes agent state to start fresh. A single run does all of the following:

- It deletes the `agent-runtime` branch, where the agent commits its work, both locally and on the remote.
- It closes every open issue that carries the `agent-building` label.
- It deletes three SSM parameters (values kept in AWS Systems Manager): `/claude-code/current-issue`, `/claude-code/session-id` and `/claude-code/infra/deploy-state`.
- It empties the S3 screenshots and previews buckets.
- It invalidates the CloudFront caches.

**The narrow remedies.**

| Problem | Targeted fix | Full fix |
|---|---|---|
| Agent appears stuck, or session is stale | Check `/claude-code/session-id`, then stop that session | `make reset` |
| CloudFront returns old content | Invalidate the cache manually | `make reset` |

For a stuck agent, the SSM parameter `/claude-code/session-id` holds the current session, and that value goes into the stop command:

```bash
make stop-session SESSION_ID=xxx
```

For stale content, the manual invalidation covers all paths of one distribution:

```bash
aws cloudfront create-invalidation --distribution-id DIST_ID --paths "/*"
```

The difference is scope. Using `make reset` to refresh CloudFront also removes the `agent-runtime` branch, closes in-progress issues and empties both buckets, whereas the manual command addresses the cache.